A proactive workflow read is worth proposing at certain moments in Claude Managed Agents (beta), even if nobody asked. The dynamic workflow is the plan an agent writes for a run, and printing it costs a paid turn, so it is offered and not simply done. One trigger is a phase that is open while no thread gets created. Another is output that changes from run to run. The third is the first run after the agent's system prompt has been changed.